`hello_server.py` is the optional sample MCP server written by the `/create-docker-mcp-tunnel` command of Anthropic's mcp-tunnels plugin. It creates a FastMCP server named `hello-server` on host `0.0.0.0` and port 9000, defines one tool called `hello`, and runs over the `streamable-http` transport. Its Compose service uses the `python:3.13-slim` image and installs the `mcp` package before starting the script.

```python
from mcp.server.fastmcp import FastMCP

mcp = FastMCP("hello-server", host="0.0.0.0", port=9000)


@mcp.tool()
def hello(name: str = "world") -> str:
    """Say hello to someone."""
    return f"Hello, {name}!"


if __name__ == "__main__":
    mcp.run(transport="streamable-http")
```